**Q: What credentials do I need for Claude for Foundation Models while building in the Simulator, and what changes at release time?**

The two stages differ. App Attest doesn't work in the Simulator, so to develop without it you need a Developer API key scoped to one workspace, created in the Claude Console. You supply it through the `.apiKey` auth mode:

```swift
let model = ClaudeLanguageModel(
  name: .sonnet5,
  auth: .apiKey(ProcessInfo.processInfo.environment["ANTHROPIC_API_KEY"] ?? "")
)
```

Shipping calls for one of two other setups. App Attest (`.appAttest`) lets you release with no back end, and a proxy on your own back end (`.proxied`) routes requests through your server. If you pick App Attest, check the models and data retention guidance before choosing a model. This Swift package is in beta and targets the OS 27 betas.